A recipe app's developer tells his lead that testing the Claude-powered meal planner will cost "around forty dollars." The lead asks where the number came from and whether it survives doubling the repetitions. He has no breakdown to show.

The cost of a full Claude eval run is N cases × R reps × the per-case cost measured in the pilot, a small trial run. Reps are repeated runs of each case. The estimate carries a low-high range, and writing out the math makes its assumptions inspectable:

```
Full run = N cases × R reps × $C ~ $Y (range $Ylo-$Yhi), ~Z minutes
```

Here `$C` is the pilot's cost per case and `Z` is the expected duration. The case and rep counts in the approved formula are what gets run, so doubling reps means presenting the estimate again. After the full run, the measured cost replaces the projection wherever it was written down.